**`organization_role` in Create Service Account (Claude API, beta)**

`organization_role` is an optional body parameter of `POST /v1/organizations/service_accounts`, the beta Claude API endpoint that creates a service account (a named non-human workload identity). It sets the account's org-level role and accepts two values, `"admin"` and `"developer"`. Leaving it out gives the default, `developer`. This body requests the higher role:

```json
{
  "name": "ci-deploy-bot",
  "organization_role": "admin"
}
```

Creating an `admin`-role account may require an interactive credential, meaning a user OAuth token or a Console session.